`user_provided_template` is the metadata field in which the Clinical Trial Initialization Skill, part of Anthropic's anthropics/healthcare repository, stores a reference to a custom protocol template supplied by the user. When a file arrives, Claude is instructed to do three things: note the file path or name in the conversation, store the reference in this field of the metadata, and confirm receipt with this message:

```
✓ Custom template received: [filename]. This will be used in protocol generation.
```